Sixty-four characters is the most that an Agent Skill's identifier may hold, and each of those characters has to be a lowercase letter, a number or a hyphen. A value such as `bigquery-skill` fits that character set, whereas `BigQuery_Skill` breaks it with capitals and an underscore. Reserved words and XML tags are also ruled out. These limits govern the `name` field in the YAML frontmatter of `SKILL.md`, the main file of a Skill written for Claude.